The Brevo plugin for Claude, listed in the Claude marketplace, includes two account-level tools alongside those for contacts, lists, segments, campaigns and templates. They are the first two entries in the plugin's list of 21 tools, one with the accounts prefix and one with the senders prefix:

```
accounts_get_account
senders_get_senders
```